Before a change to Claude for Financial Advisors is pushed, its author verifies two things. First, `.claude-plugin/plugin.json`, `.claude-plugin/marketplace.json` and `.mcp.json` must each be valid JSON. Second, every relative path that a `SKILL.md` refers to has to exist. If the resulting pull request touches `.mcp.json`, the file that declares connectors, each connector URL is then probed by a workflow named `check-mcp-urls`.